**`trigger` on an auto-disabled telemetry destination**

The `trigger` field explains why a telemetry destination was disabled automatically. It belongs to the `platform_telemetry_destination_auto_disabled` activity in Anthropic's Compliance API feed (`GET /v1/compliance/activities`) and takes one of four values:

- `"sustained_failure"`: deliveries failed for longer than Anthropic allows.
- `"invalid_address"`: deliveries failed that long, and the hostname does not resolve to a public address.
- `"redirect"`: the endpoint answered with an HTTP redirect.
- `"unspecified"`